**Marketplace sync after a merge in Claude Tag**

The marketplace sync is the stage that carries a skill change from a Claude Tag skills repository to the organization. It is triggered by a push to the repository's default branch, at which point the updated plugin syncs automatically. This relies on **Sync automatically** being on for the registered marketplace. The next new thread in any covered channel then uses the updated skill.